An operations lead rolling out AI tools to a corporate finance group needs to explain, step by step, what happens between handing Claude an empty template and getting filled slides back. The pitch-deck skill in Anthropic's anthropics/financial-services repository defines this as its Template Population Workflow, which has five phases. The skill has Claude copy a checklist and use it to track progress:

```
Pitch Deck Progress:
- [ ] Phase 1: Extract and validate source data
- [ ] Phase 2: Map content to template sections
- [ ] Phase 3: Populate slides with proper formatting
- [ ] Phase 4: Validate → Fix → Repeat until clean
- [ ] Phase 5: Final verification
```

In this order, the numbers are checked against their sources and mapped to the template before any slide is filled. Phase 4 is a feedback loop that repeats until all checks pass or escalation to the user is triggered, and Phase 5 is a last verification before delivery.